Order matters in verifying that a SPIFFE workload can reach the Claude API through Workload Identity Federation: token first, SDK second. Get a token from SPIRE Agent, or from the CLI or Workload API client of whichever other SPIFFE product you run, and decode its payload. Look for the registered OIDC Discovery Provider URL in `iss`, the workload's SPIFFE ID in `sub`, and `https://api.anthropic.com` among the `aud` values. Once this token, called a JWT-SVID, agrees with the federation rule, try the SDK sample.